A recruiting platform's old pilot Slack workspace is still connected to Claude. The developer tries to disconnect it in claude.ai and is refused, then looks for an API call to do it and finds nothing.

The refusal comes from Claude Tag read-only mode, an organization setting that blocks most manual changes to Claude Tag. Disconnecting a Slack workspace is among the refused changes that the Claude Tag API can't make either, so the mode has to come off:

1. An organization owner turns off **API / Terraform read-only mode** on the **Advanced** tab of Claude Tag's **Slack** page in claude.ai.
2. The workspace is disconnected in claude.ai.
3. An owner turns the mode back on.

Between the first and third steps, the mode refuses no manual changes at all. The Claude Tag API is in beta, for Claude Enterprise organizations only.